**The `x-should-retry` header on a 500 `api_error`**

`x-should-retry` is a response header that says whether a failed Claude API request should be sent again. On a 500 `api_error`, which means something unexpected failed inside Anthropic's systems, a value of `false` tells you not to retry. Should the error persist, contact support and include the request ID, which error responses carry in the `request_id` field.